Sofia watches spending for a small analytics consultancy and fears an agent that asks the expensive model for help too often. In Claude Managed Agents, that helper is the advisor, a more capable model consulted mid-turn. Its tokens bill in addition to the working model's, consultation spend is bounded only by the consulting turn, and there is no per-consultation cap.

The control is a session budget, which makes an over-eager escalation habit pause at a known ceiling. Her developer sets it with the Python SDK, where `agent` and `env` are the agent and environment created earlier:

```python
session = client.beta.sessions.create(
    agent=agent.id,
    environment_id=env.id,
    title="Quarterly report plan",
    budget={"type": "limit", "max_list_cost": {"currency": "USD", "amount": "500"}},
    initial_events=[
        {
            "type": "user.message",
            "content": [{"type": "text", "text": "Plan the quarterly report."}],
        }
    ],
    betas=["managed-agents-2026-04-01"],
)
```

The amount is in cents, so `"500"` means $5. The `betas` list carries the `managed-agents-2026-04-01` beta header.